A front-end developer wrote a two-column transcript viewer, with people on the left and Claude on the right, and it crashes on some remote sessions. The cause is a third kind of entry. Anthropic's Compliance API endpoint Retrieve remote session messages (`GET /v1/compliance/apps/sessions/remote/{claude_remote_session_id}/messages`) gives each entry a `role` of `user`, `assistant` or `control`.

The `control` role marks a control event. Examples are a permission request, an answer to one, or a request about a tool call on the user's own computer. His viewer needs a third branch for these, perhaps a centered row between the two columns. That branch should loop over the whole `content` array and render each block by its own `type`, because an entry with `role` `control` can hold other blocks as well as control ones.